**Our company has a Claude Team plan with a mix of seat types. My understanding is that each person gets a separate API credit balance and the total grows with headcount without limit. Is that how it works?**

Not quite, on either point. The Team plan's monthly Claude Platform API credit is calculated per seat, at $20 per Standard seat and $100 per Premium seat, but the credits are pooled, and the pool is capped at $500 a month. For example, five Standard seats and two Premium seats add up to $300 a month. Six Premium seats would add up to $600, so the cap holds that team at $500. Anthropic announced these amounts on October 7, 2026.